`contact-center.md`, the Contact Center reference in the rest-api skill of the Zoom plugin for Claude, is meant for endpoint discovery and inventory of the Zoom Contact Center API. It draws a line between itself and the skill's examples folder: "Use `../examples/` for orchestration patterns, not as the canonical source of path names." Path names therefore come from the reference file, while the examples folder supplies orchestration patterns.